Cleaning up sessions you no longer need in Claude Managed Agents (beta) calls for a particular order. Save any events worth keeping to your own logs through the events API, make sure the session is not `running`, since deletion isn't possible in that state, and then delete it. Deletion is what ends retention of session history. Archiving the session instead leaves that history in place.